**A conversation about a very large job on Claude Mythos 5.1**

**Priya:** I have an archive of 600k words plus some scanned diagrams, and I want one 200k-token report back. We're verified for Claude Mythos 5.1. Will it work?

**Tom:** The diagrams are fine, because Claude Mythos 5.1 takes images as well as text and answers in text. The word count is the first problem. Its context window is 1M tokens.

**Priya:** I had a million tokens down as about 750k words.

**Tom:** That held for models before Claude Opus 4.7. On the current tokenizer, which came in with that model, a million tokens is nearer 555k words, or 2.5M Unicode characters. Your 600k words would be over, so split the archive.

**Priya:** And the report?

**Tom:** Max output on the synchronous Messages API is 128K tokens for Claude Mythos 5.1.

**Priya:** Isn't there a beta header for longer output in batches?

**Tom:** Yes, `output-300k-2026-03-24` allows up to 300k output tokens on the Message Batches API. The models named for it are Claude Opus 5.5, Opus 5, Sonnet 5.5, Sonnet 5, Haiku 5.5, Opus 4.8, Opus 4.7, Opus 4.6 and Sonnet 4.6. Claude Mythos 5.1 isn't on that list, so plan the report in pieces.

**Priya:** Then batching gains me nothing?

**Tom:** It halves the bill. Claude Mythos 5.1 is $10 per million input tokens and $50 per million output tokens, and the Batch API takes 50% off both. Your 200k output tokens cost $5 instead of $10.